Before uploading a draft manuscript to Claude, ecologist Hana wants to know where it would end up. She can ask Claude itself. She opens claude.ai, starts a new chat, and sends this prompt from the Claude Academy course AI Fluency for Scientists (beta):

```
Read this privacy policy: https://www.anthropic.com/legal/privacy

Answer the questions below from this document only.
1. How is my data used, and stored?
2. Is my data used to train models, and what choices do I have?

For each question, give me a short answer, and cite the specific language from the privacy policy.
```

The words "from this document only" tell Claude to base its answers on the policy text. One exception applies: anyone on a Team or Enterprise plan should give Claude the agreement that covers that plan instead. That is Anthropic's Commercial Terms and Data Processing Addendum or the institution's own agreement, and an administrator can say which.